Which part of the application rewrote the history? The Claude API's preserved-thinking check flags invalid thinking blocks without naming a line of code. The answer comes from logging a client-side digest of `system`, `tools` and `messages` for every request and finding where it changed, because that request directly follows the edit. To line this up with the code that builds requests, use the turn number that the `drop_block_probe.py` replay script reports as `first_break_turn`.